**Q: Why is the Claude Office add-in setup asking for my Google Cloud project when all our traffic goes through a gateway?**

That happens when `gateway_api_format` is set to `vertex`, which tells the add-in that the gateway is a thin pass-through keeping Vertex's wire format (`…:rawPredict`). With that format, the claude-for-msft-365-install setup wizard also captures `gcp_project_id`, your GCP project, and `gcp_region`, which is typically `us-east5`. Both values are path segments in the URL that the add-in constructs, so it needs them even though it sends the request to your gateway. Alongside those two keys, `gateway_url` points at the gateway's pass-through path, such as one ending in `/vertex_ai/v1`.